Printing every object that comes back from an agent session floods the terminal of a developer prototyping a crossword-clue generator. She wants only the agent's words, and she wants the script to end by itself.

A Claude Managed Agents session (beta, header `managed-agents-2026-04-01`) emits typed events, so a Python consumer iterates over the stream and branches on `event.type`. The reply text is in `agent.message` events, whose `content` is a list of blocks; the ones with `block.type == "text"` carry `block.text`. Two event types end the loop: `session.status_idle`, meaning the agent has stopped and awaits input, and `session.error`.

```python
# stream comes from client.beta.sessions.events.stream(session.id)
for event in stream:
    match event.type:
        case "agent.message":
            for block in event.content:
                if block.type == "text":
                    print(block.text, end="")
        case "session.status_idle":
            break
        case "session.error":
            break
```

Other event types match no case and print nothing.